**Q: We're hiring ten people in April. When do their Claude Enterprise seats get charged, and can we drop seats later if plans change?**

On usage-based Claude Enterprise plans, you pay upfront, at the start of the annual billing cycle, for however many seats the plan has then. Seats added partway through the term are charged immediately, prorated for the rest of the year. Say your plan began January 1 with 50 seats: those 50 were charged upfront, and adding 10 more on April 1 triggers a charge right away for the remaining months. Be careful about over-buying if you are self-serve, because seats cannot be removed mid-term on self-serve Enterprise plans.